**The auto mode classifier's token overhead**

The auto mode classifier is the component of Claude Code's auto mode that consumes a small number of extra tokens per tool call. Anthropic calls those extra tokens overhead. As of August 7, Anthropic no longer charges Claude Code users on Pro, Max, and Team plans for it. That date comes one week before August 14, when auto mode becomes the default for new Claude Code sessions on the same three plans.